**Q: My Android app built on the Zoom Video SDK shows no picture from my own camera, and my mic is silent too. I've been turning on video and audio right away, before the join finishes, so they're ready early. That's fine, isn't it?**

No, that ordering is one of the things to fix. For local video or audio that does not start, the Android troubleshooting guide in the partner-built Zoom plugin for Claude (part of Anthropic's knowledge-work-plugins repository) says to ensure that start media calls happen after join success. Wait until the join has succeeded, then start video and audio.

The guide lists another check for this symptom: look at the app's runtime permissions and at the OS-level privacy controls on the device.